**Questions and answers on versions in the Anthropic Ruby SDK**

*Which Claude API version do my Ruby requests use?*

Every request to the Claude API runs against an API version. The Ruby SDK uses whichever one was current on the release of the SDK's major version, so the major version of the installed `anthropic` gem tells you which API version applies.

*How do I move to API version `2026-10-21`?*

Upgrade the gem to a new major version. Release 2.0.0 is the earliest Ruby SDK version whose requests use `2026-10-21`.

*What versioning scheme does the gem follow?*

It follows SemVer (semantic versioning) conventions.

*Can type definitions change without a major release?*

Improvements to the `*.rbi` and `*.rbs` files are classed as non-breaking. Those files hold type definitions and are not runtime code. A project that uses the RBI definitions with Sorbet can therefore receive improved types in an update that is not treated as breaking.

*What if I need an endpoint that my installed version doesn't document?*

Call it with the client's `request` method, which keeps authentication, retries and the like:

```ruby
anthropic = Anthropic::Client.new
response = anthropic.request(
  method: :post,
  path: '/undocumented/endpoint',
  query: {"dog": "woof"},
  headers: {"useful-header": "interesting-value"},
  body: {"hello": "world"}
)
```

The path and values shown are placeholders for the real endpoint and its data.